An owner handed a cleaner, more modern layout than their own will end up rebuilding it manually so that it resembles their other proposals. That rework defeats the purpose of having Claude draft the document. The better course is to reproduce the existing template faithfully, weak spots included, and to hold suggestions until the proposal has gone out. "Familiar beats better" is how the principle is phrased in the entry on redesigning a template, found in the gotchas file of the proposal-builder skill in Anthropic's Small Business plugin.